**Q: One of our organization owners is out for two weeks and a setting on her organization's Config page needs fixing. Could the owner of a different organization do it, or who can? We're on Claude for Government.**

A tenant administrator can. In Claude for Government, tenant administrators are able to open the Config page of any organization in the tenant and act on that organization's behalf, so one of them can make the change while the owner is away. The owner of a different organization can't help, since organization owners see only their own organization. The Config page is at **Settings > Config** in the admin portal, and it lists the same settings at the tenant and organization levels.